A solutions consultant has a client whose in-house access arrangement matches none of the flows she finds described for the Model Context Protocol (MCP). The client asks whether building it anyway is forbidden.

The MCP proposal SEP-1046, created on 2025-07-23, treated this as a common question. It called for the MCP authorization specification to indicate that implementers may implement other authorization scenarios beyond those defined, and to emphasize that the specification sets the baseline requirements. It also called for the specification's overview to describe the different authorization flows and when each is applicable, as guidance for implementers. On that design, she can tell the client that extra scenarios are permitted on top of the baseline. She should cite the current MCP specification for the wording, because SEP-1046 is a Final historical record.